**Q: TypeScript Claude Agent SDK, custom system prompt, half static and half per request. How do I split it for caching?**

Import the `SYSTEM_PROMPT_DYNAMIC_BOUNDARY` marker and give it its own array element between the two halves:

```typescript
import { readFile } from "node:fs/promises";
import { query, SYSTEM_PROMPT_DYNAMIC_BOUNDARY } from "@anthropic-ai/claude-agent-sdk";

const instructions = await readFile("triage-instructions.md", "utf8");
const ticketContext = "Customer plan: Enterprise. Other open tickets from this customer: 3.";

for await (const message of query({
  prompt: "Triage ticket 4821",
  options: {
    systemPrompt: [instructions, SYSTEM_PROMPT_DYNAMIC_BOUNDARY, ticketContext]
  }
})) {
  // ...
}
```

The SDK sends everything before the marker as one text block and everything after it as a second block, and each block gets its own cache breakpoint. Outside the Claude API and Claude Platform on AWS (on Amazon Bedrock or an LLM gateway, for example), or with pre-release capabilities off, you need Claude Code v2.1.334 or later, bundled in the TypeScript SDK from v0.3.334.